Business teams that want data answers they can check and then run again, while working in Claude, are the audience Prophecy names for one of the plugins in the Claude marketplace. The company sums up the offering as "Governed data work for business teams, right in Claude." That plugin is called Prophecy DataGPT.